Hand-rolling auth for an MCP server is something Anthropic's `build-mcp-server` skill advises against until the existing SDK helpers have been checked. Forwarding auth to an upstream identity provider is the job of `proxyProvider`. Checking bearer tokens against a verifier that the developer supplies is handled by the `bearerAuth` middleware. Serving the metadata, authorize and token parts of an OAuth authorization server in Express falls to `mcpAuthRouter()`. All three are found in the module `@modelcontextprotocol/sdk/server/auth`.